An identity engineer at a state health department already keeps every employee and team in the department's directory. She wants staff to sign in to their new AI tool with existing credentials, and she wants a person's group membership to determine their limits.

Claude for Government, Anthropic's platform for federal and state agencies, supports this arrangement. Agencies connect their own identity provider for single sign-on, and setup is self-serve in the admin portal. SCIM, a standard for syncing users and groups from an identity provider, handles the second part: SCIM group mappings set the rate limits, dollar caps and allowed models for each seat tier. The engineer connects the provider in the portal and maps the department's groups to tiers.